**Design note: table layout for a Claude Code productivity dashboard**

*Data feed.* The dashboard loads from Get Claude Code Usage Report, the Claude API's beta endpoint at `GET /v1/organizations/usage_report/claude_code`. It supplies daily aggregated metrics on an organization's Claude Code users, and custom dashboards and developer productivity analysis are its stated purpose.

*Context columns.* We store `date` as a timestamp, because the API delivers the covered UTC day as an RFC 3339 value at midnight UTC, such as `2025-08-08T00:00:00Z`. Charts label their days as UTC days. `organization_id` identifies the organization that owns the usage. `terminal_type` is a string for the terminal or environment where Claude Code was used, for example `iTerm.app`, and it becomes a filter.

*Account columns.* Two fields describe the account, and they get separate columns. `customer_type` holds `"api"` for API customers or `"subscription"` for Pro/Team customers. `subscription_type` holds the tier, `"enterprise"` or `"team"`. That column must allow empty values, since the field is optional and is `null` for API customers.

*Measure columns.* The `core_metrics` object is flattened into five numbers:

| Column | API field |
|---|---|
| Sessions | `num_sessions` |
| Commits | `commits_by_claude_code` |
| Pull requests | `pull_requests_by_claude_code` |
| Lines added | `lines_of_code.added` |
| Lines removed | `lines_of_code.removed` |

*Labeling.* Sessions are the distinct Claude Code sessions that the actor (the user or API key behind the record) initiated. The commit and pull request counts cover what was created through Claude Code's commit and PR functionality, so the chart titles say "via Claude Code" and do not present them as a developer's whole output. The line counts are likewise the totals that Claude Code added or removed across all files.